**"found and not posted"**

In Claude Code Review, the managed service that reviews GitHub pull requests, a review body sentence ending "found and not posted" counts nits and pre-existing findings that a re-review left out. A nit is a minor issue worth fixing, and a pre-existing finding is a bug that was in the codebase before the pull request. The sentence belongs to later reviews that start on their own, such as after a push, which post fewer findings of these two severities.